Copying a custom tool's options onto every entry in `tools` breaks a request that uses async tools on the Claude Messages API. One entry answers with a 400 error if it carries `eager_input_streaming`, `allowed_callers`, `defer_loading`, `strict` or another optional tool property of that kind. The single general property it does take is prompt caching's `cache_control`, which remains optional. That entry is the wait tool, `wait_20261101`, which Claude Opus 4.8 and newer models call when they're pausing for the result of a slow custom tool.